**Q: `claude --bg -c-verbose` exits with an error now. Why?**

Claude Code 2.1.359 (January 5, 2027) changed `claude --bg` to exit with an error on arguments that it could misread, and `-c-verbose` is one of them. Type the options apart instead:

```
claude --bg -c --verbose
```

Two other inputs were named as examples that trigger the same exit: a `--resume` value that starts with a dash, and piped text that is a single word beginning with a dash. If a script that calls `claude --bg` began failing after the update, check it for joined options and for those two cases.